**What does Claude actually do at bunq day to day?**

Two of the jobs described in Anthropic's bunq customer story are investigating banking problems and processing documents. For investigations, bunq uses Claude to plan and carry out multi-step inquiries autonomously. These cover failed payments, transaction disputes and account issues. For documents, bunq relies on image recognition so that receipts are handled and documents are verified automatically, and the story describes this processing as instant. Both jobs fit the multi-agent system that bunq, a European neobank, built to investigate issues, process documents and execute banking operations when users ask it to.